The `default` field in Model Context Protocol (MCP) elicitation schemas supplies a value that a client can pre-populate when a server asks a user for information. SEP-1034, created 2025-07-22, made this field optional, which the `?` marks in its TypeScript definition:

```typescript
export interface NumberSchema {
  type: "number" | "integer";
  title?: string;
  description?: string;
  minimum?: number;
  maximum?: number;
  default?: number;
}
```

Making the field required was considered and rejected, because required defaults would break existing implementations. SEP-1034 has Final status and is a historical record, so the current MCP specification governs.